Every question to a board-game rules helper is sent to Claude Haiku 4.5 along with the same long rulebook. The developer wants to know what reusing that text would cost compared with the normal input price of $1 per million tokens.

Prompt caching fits, and it prices writing to the cache separately from reading from it. For Claude Haiku 4.5 the rates are:

| Operation | Price per million tokens |
| :---- | :---- |
| 5-minute cache write | $1.25 |
| 1-hour cache write | $2 |
| Cache read | $0.10 |

Both writes cost more than ordinary input, while a read costs 10% of it. The $0.10 figure belongs to Claude Haiku 4.5 and does not carry over, because cache read pricing differs by model. A read is 5% of the base input price on Claude Opus 5.6 and Claude Sonnet 5.6, and 2.5% on Claude Fable 5.2.